The operations coordinator at a growing design firm was tired of reimbursing a dozen individual Claude subscriptions and of having no single view of who had access when someone joined or left. What she wanted was one bill and one place to manage people. The Claude Team plan provides centralized admin controls and billing, which Anthropic says make it easy to manage a team. Instead of scattered personal accounts, the firm would hold Team seats, standard or premium, paid annually or monthly, and an admin could purchase additional capacity if power users needed it. Anthropic listed these controls in its January 28, 2026 update on the Team plan, alongside lower seat prices.